**Freezing the fleet for a release month**

A release manager at a ticketing company wants every machine that runs Claude Code cloud sessions to stay on the same release through a busy month. The machines are runners in a Claude Code self-hosted environment (public beta on Team and Enterprise plans), and pinning the version does what she needs.

For runners built from an image, she builds the image with a pinned version. On a bare host, she installs a specific version and disables auto-updates.

One check comes first: the chosen version must support every model that sessions use. The 5.6 models, for example, need Claude Code v2.1.354 or later. If a model requires a newer version than the pinned one, the server rejects requests for it with "Claude Code does not support this model", and that error names the minimum version.